**Release briefing: version drift and final probes for Zoom Contact Center**

*Reference document.* This briefing draws on the Contact Center 5-Minute Preflight Runbook, found at `skills/contact-center/RUNBOOK.md` in the partner-built Zoom plugin of Anthropic's knowledge-work-plugins GitHub repository. The runbook is meant for use ahead of deep debugging, as a fast way to catch the integration failures that occur most often. It describes itself as an operational convention that is recommended, not as a file the skill requires, and `SKILL.md` is the entrypoint of the skill.

*Enforcement calendar.* The runbook states that Zoom enforces minimum SDK versions every quarter. Enforcement falls on the first weekend of four months:

- February
- May
- August
- November

*Drift.* Naming and signatures can drift, so the runbook advises re-checking the docs and the changelog before a release. It flags one deprecation to watch, in the iOS SDK, where `onService:error:detail:description:` supersedes the deprecated `onService:error:detail:`.

*Probes.* The runbook lists four short tests of a working integration:

1. The app context and status APIs give back valid values.
2. An agent's switch between engagements causes engagement events to fire.
3. Chat, video and scheduled callback can each go through one start and one end with no stale state left behind.
4. Web integrations meet no blocks from CSP or a domain allow-list.